**Q: User asks, Claude calls a tool, Claude answers, user asks again. On Claude Haiku 4.5 with thinking, what occupies the context window at that last step?**

Claude Haiku 4.5 is one of the models on which the Claude API strips previous thinking blocks, so the earlier thinking tokens stop counting at that point. Everything else from before still counts: the tools, the first user message, the text responses, the tool use request and the tool result, along with the new user message.

Because the new `user` turn sits outside the tool use cycle, Claude generates a new thinking block, and that block in the current `assistant` turn counts toward the window too. Models that keep previous thinking, such as Claude Haiku 5.5, also count the older blocks unless you clear them.